**Is the Files API only for inputs?**

*I had it filed mentally as "the upload thing." Now my Claude Managed Agents agent generates charts, and I'm looking for whatever separate service hands those back.*

It's the same API. For Managed Agents, the Files API covers both directions. Inbound, you upload and manage files that sessions use as resources, starting with `POST /v1/files`. Outbound, you download files that the agent wrote to `/mnt/session/outputs/` inside the session.

For your charts, have the agent save them in `/mnt/session/outputs/`. List them with `GET /v1/files?scope_id=...`, which narrows results to that session's output files, and fetch each one with `GET /v1/files/{id}/content`. In the SDK, these operations live under the beta namespace `client.beta.files`.